**The `/copy` command in Claude Code**

`/copy` was added to Claude Code in version 2.1.59 (February 26, 2026). When code blocks are present, it shows an interactive picker for selecting either an individual code block or the full response.

```
/copy
```

Version 2.1.63 (February 28, 2026) put an "Always copy full response" option in that picker. Once it is selected, later `/copy` commands skip the code block picker and copy the full response directly.